A key in the Claude Code workspace may be one that Claude Code created when a member signed in with a Claude Console account. The beta Usage and Cost Analytics API puts that key's ID in `api_key_id`, yet credits the requests to the person rather than the key. Members who signed in without a key get `null` in that field but are credited just the same, so `actor` identifies the member under either method.